Before implementing a call such as `CreateArticle` or `GetZVATranscripts`, a developer should open that operation's page on Zoom API Hub and read off the exact scopes it needs. The reason is that each operation defines its own scope names, which are often granular. This advice comes from the partner-built Zoom plugin for Claude, in its reference for the Zoom Virtual Agent API.